To call the Claude API's beta endpoints for federation rules, a caller first needs an OAuth access token scoped to `org:admin`, because Admin API keys are not accepted there. The token can come from a workload identity federation rule, where workload identity federation is abbreviated WIF. Alternatively, it can come from a login command that requests the scope by name:

```
ant auth login --scope org:admin
```